**Q: My pairwise template for a Claude API eval always lists "Baseline response" first and "New response" second. Consistent formatting is good, right?**

That template has two flaws when an LLM judge is comparing the pair.

The fixed order exposes you to position bias, where a response's slot affects the verdict. Randomise which response is A and which is B for every case, or score both orders and average the two results.

The headings invite label deference, where the judge is swayed by being told what each response is. Never reveal which one is the "reference", "baseline" or "human" response. Call them A and B in the judge's prompt, and keep the mapping back to your variants in the harness code.